Half of a 120-day lead time is 60 days, which is the safety buffer a slow import would get if nothing limited it. Long lead times need proportionally more room, but beyond 30 days the better move, according to Anthropic's inventory-planner skill in the small-business plugin, is to order more often and not to order more. Its buffer therefore takes the larger of 7 days and half the lead time and stops at 30:

```
buffer = min(30, max(7, lead_time_days ÷ 2))
```

Days of cover, the time that stock will last, is then measured against lead time plus this buffer.